Trusted Devices, a beta feature of Claude Code announced on June 25, 2026, adds a verification step to Remote Control for Team and Enterprise organizations. While it is turned on, members have to verify their device first. Only after that can they view a local Claude Code session remotely or steer one remotely, since the requirement covers both watching a session and directing it.